A science editor is fact-checking a report on competing drugs. For each statement, he wants to know where it came from and what the original text said.

The waypoint files of the asset-comps skill in Anthropic's anthropics/life-sciences repository, which store the skill's resumable state, back findings with three fields: `source_url`, `source_type` and a verbatim `quote`. Additional evidence in `findings.json` goes in `other_sources`, where each entry names the field that it `supports`. For a competitor it looks like this:

```json
{
  "supports": "[field the source backs: mechanism, limitations, commercial...]",
  "source_url": "[URL]",
  "source_type": "[type]",
  "quote": "[verbatim]"
}
```

He matches each claim to its evidence through `supports`, then compares it with the quote. Licensed records are treated differently: for them, the `licensed` exception in `00-research-standards.md` is followed in place of `source_url` and `quote`.